ChatAndBuild, a no-code AI app development platform that uses Claude, estimated that agents created by its users could generate $84M in revenue in Year 1, growing to $500M+ by Year 3. The estimate rested on having 140,000 users who could sell the AI agents they create. Both amounts are the company's projections, reported in Anthropic's case study, and neither is realized revenue.